**Compaction summaries keep dropping details I care about. Can I add a hint to the built-in prompt?**

You can supply your own prompt, but it is a replacement rather than an addition. On-demand compaction on the Claude API (beta `compact-2026-09-04`) summarizes with the API's default prompt unless `compaction` includes a non-blank `instructions` string. That string can run to 16,384 characters, and it takes the place of the default completely.

```json
{
  "compaction": {
    "type": "summarize",
    "instructions": "Summarize this trip-planning conversation. Keep every date and city agreed so far, and the user's latest open request. Do not call tools; respond with the summary text only."
  }
}
```

Spell out what the summary has to keep, and tell the model not to call tools. A summarization call that makes a tool call produces no summary.